**How isolated should Claude Code jobs be on our CI runners?**

Sandbox them. In the AI-native SDLC playbook's CI/CD setup, agent jobs run in containers, and those containers sit under a network policy. The tokens a job receives are short-lived and scoped, and by default the job holds no production credentials at all.

The purpose of the sandbox is to let long-running agents execute safely inside the pipeline. Plan for it as infrastructure from the start: a sandbox profile for agent jobs, without standing production credentials, is one of the things needed before Claude Code runs in CI/CD.